A wedding caterer already spends part of her planning day talking with Claude, and she wants a way to collect guests' meal choices and later read through the answers without switching to another program. Jotform covers this. It is listed in the Claude marketplace as a plugin, also called a connector, under the description "Create forms, surveys, quizzes & analyze submissions."

The listing says that users can create, edit and analyze forms directly inside Claude, "all without leaving Claude." That spans all three stages of her job: making the meal-choice form, changing it when the menu shifts, and going through the responses that come back. To start, she opens the Jotform page in the Claude marketplace and chooses "Add to Claude." She then works with her forms in natural language within the conversation.